**Can someone give me a working terminal command to dump our organization's spend limits?**

This curl command calls the Claude API's List Spend Limits endpoint:

```bash
curl https://api.anthropic.com/v1/organizations/spend_limits \
    -H 'anthropic-version: 2026-10-21' \
    -H 'anthropic-beta: spend-limit-reads-2026-09-26' \
    -H "Authorization: Bearer $ANTHROPIC_API_KEY"
```

It sends three headers: the API version `2026-10-21`, the beta flag `spend-limit-reads-2026-09-26`, which is required because the endpoint is in beta, and your key from the `ANTHROPIC_API_KEY` environment variable as a bearer token. With no query parameters you get up to 20 limits of all scope types in `data`, plus a `next_page` cursor. Claude Console organizations must first request access to the early access preview from their Anthropic account team.